**Choosing how a SPIFFE workload hands its identity to the Anthropic SDK: what are the options, and which is the least work?**

You have two. Both deliver the JWT-SVID, the signed token that proves a workload's SPIFFE identity and that the Anthropic SDK exchanges through Workload Identity Federation for a Claude API access token.

1. **A file.** spiffe-helper, a sidecar utility, keeps the JWT-SVID in a file, and the SDK reads it from there.
2. **A token provider.** You give the SDK a provider that fetches the JWT-SVID from the SPIFFE Workload API, which removes the need for spiffe-helper.

For the least code, take the file. It is also the option that every SDK language supports, whereas the Java SDK doesn't accept a token provider.